**How much text a new memory can hold on Amazon Bedrock**

Up to 102,400 bytes (100 kB) of UTF-8 text fit into a memory created on Amazon Bedrock, a memory being a text document stored at a path in a memory store. At the low end, a memory can start with no text at all, which you get by sending the empty string `""`. Both rules belong to one field, the `content` body parameter of the Claude API's beta Create a Memory endpoint.

```json
{
  "content": "",
  "path": "/P"
}
```